**Why unquoted attributes can hide a mod's backdrop**

In the Desktop app, SVG attribute values without quotes can cause tags to be counted as nesting levels even when they aren't nested. That matters because a Claude Code mod's backdrop goes undrawn above 128 levels, with the root `<svg>` as one of them. It also goes undrawn with more than 256 `<marker>`, `<clipPath>`, `<mask>`, and `<pattern>` elements in total, or more than 512 filter elements named with an `fe` prefix, like `<feMergeNode>` and `<feOffset>`. All of these are counted in the `source` of the backdrop `Svg`.